**Three organizations, three outcomes: OAuth for tunneled MCP servers in Claude Enterprise**

Each organization below reaches an MCP server through an MCP tunnel. With no extra setup, Claude learns the OAuth URLs from the authorization server's metadata and from the MCP server's `/.well-known/oauth-protected-resource` document.

**A retailer with an open identity provider.** Its authorization server is public, its published endpoint URLs are public, and no source-IP allowlist blocks Anthropic. The retailer skips the tunnel OAuth setup entirely.

**A publisher with an allowlist.** The authorization server is public, but its source-IP allowlist excludes Anthropic's outbound IP addresses, so sign-in fails. Desktop clients on the publisher's network also read the metadata to sign in. That one condition points to *Tunnel OAuth configuration*, where a connector setting holds the URLs and both documents stay untouched. The same choice would follow if the team couldn't edit both documents, preferred to keep tunnel hostnames out of them, or ran a server that adds its own issuer to the redirect after sign-in, as Keycloak does. The cost is a new connector, and members who were connected have to connect again.

**A manufacturer with a private server.** Only the company network can reach the authorization server, and its metadata lists internal hostnames, as is usual. Members can't sign in until Claude's calls to that server go through the tunnel. No internal client reads the documents, the team can edit both and accepts tunnel hostnames in them, and the server adds no issuer to the redirect. Since none of those cases applies, the team picks *split metadata*: the documents give browsers one hostname and give Claude a tunnel hostname. The `issuer` then changes for each application that validates it, and connected members might need to connect again.

The publisher and the manufacturer each complete only their chosen method.